"Looks right — approve the restock." is the third of five sample portal turns for the ACME retail demo in anthropics/commerce-agents. Nothing is applied by that chat message until the restock is approved on its preview card, and the final two turns come after the approval. All five are run by `scripts/smoke_chat.py --vertical retail --merchant`. Dropping `--merchant`, as in `scripts/smoke_chat.py --vertical retail`, runs the three sample storefront turns instead.